**IRSA, task roles, and instance profiles for the Claude apps gateway**

IRSA gives a Claude apps gateway on EKS its Amazon Bedrock credentials through an IAM role. Create the role with the Bedrock permissions policy and a trust policy for your cluster's OIDC provider, scoped to the gateway's service account. Then annotate the service account:

```yaml
eks.amazonaws.com/role-arn: arn:aws:iam::<acct>:role/claude-gateway
```

On ECS or EC2, attach the IAM role to the task definition or instance profile instead. Either way, `auth: {}` on the `bedrock` upstream in `gateway.yaml` picks up the role.